**Changing a Zoom webinar's registration questions or a registrant's status**

Reviewing the registration questions of a webinar in the Zoom Meetings API is a GET on `/webinars/{webinarId}/registrants/questions`, which is `webinarRegistrantsQuestionsGet`; editing them is a PATCH to that path, `webinarRegistrantQuestionUpdate`. Updating a registrant's status uses a different method and path, `PUT /webinars/{webinarId}/registrants/status`, with the operation ID `webinarRegistrantStatus`. The partner-built Zoom plugin in Anthropic's knowledge-work-plugins GitHub repository includes these three endpoints under its Webinars tag.